Working out what to build, studying the existing code, resolving ambiguities and drafting several implementation approaches are the four opening steps of a 7-phase process for developing features. In sequence they are named Discovery (Phase 1), Codebase Exploration (Phase 2), Clarifying Questions (Phase 3) and Architecture Design (Phase 4). They belong to the workflow that the `/feature-dev` command launches in Anthropic's Feature Development Plugin.